`main.log`, the Claude Desktop log, records which keys from a bootstrap server's response were dropped and why. A bootstrap server is the organization's HTTPS endpoint that returns each user's configuration. Keys that go unapplied likely failed schema validation, are structurally excluded, or were dropped by origin pinning. The log's location depends on the platform:

- macOS: `~/Library/Logs/Claude-3p/main.log`
- Windows: `%LOCALAPPDATA%\Claude-3p\logs\main.log`
- Linux: `~/.config/Claude-3p/logs/main.log`

An **Apply settings from your organization?** dialog is a different case, in which the entire response awaits user consent.